Under preserved thinking, the Claude API feature that decides which returned reasoning a supported model can reuse, a thinking block is bound in up to three ways. First, it is bound to everything ahead of it in the request: `system`, `tools` and all earlier messages. Second, it is bound to the model, because a given model reads the thinking blocks of only some other models. Third, for some models but not all, it is bound to an account.